**Fixed a typo while dictating in Claude Code tap mode. Now the footer says the prompt changed and Space won't record. How do I get going again?**

The full message is `dictation stopped: the prompt changed`. Claude Code's voice dictation shows it when the text in the prompt changed during a tap-mode recording, and typing in the prompt, as you did to fix the typo, is one way that happens.

To dictate again, first send the prompt or clear it. Tap mode starts a new recording when the input is empty, so after either action a tap on `Space` records as usual. Resuming from the end of the existing words isn't available here, because that option works only when the dictated words haven't been edited.